# Message Batches API speed and the 24-hour limit

The Message Batches API on Claude Platform works through every batch of Messages requests as fast as it can, and most batches are done in less than 1 hour. That figure describes the typical case. The firm boundary is 24 hours: a batch whose processing is still incomplete at that point expires. Processing might be slowed according to current demand and the volume of requests you send, and in that situation you might see more requests expire after 24 hours.